**How much human review does Anthropic's AI-native SDLC guide suggest for different kinds of code?**

It scales review with risk. Anthropic's article "The path to an AI-native SDLC: where and how to start" (December 17, 2026) illustrates three tiers for a team's code, running from lower to higher risk. Exploration code, such as prototypes and throwaway scripts, gets the lightest touch: people review the output. Routine code, meaning things like small, well-tested changes, has people reviewing test results and findings. Critical code, with payments and authentication as the examples, has people review every step from spec to release. SDLC here stands for software development lifecycle.